Single-agent systems have three core components in Anthropic's guide "Building effective AI agents." An AI model serves as the reasoning engine, a prompt defines the agent's role and capabilities, and a toolkit of integrations lets the agent interact with external systems and perform specific functions. Skills form an additional layer that supplies specialized domain knowledge, workflows and best practices beyond base training. With them, a single agent can handle complex tasks that might otherwise require multiple specialized agents.